The unified HIPAA configuration, an organization setting on Claude Enterprise plans for organizations with a Business Associate Agreement, doesn't stop work that is already running. Sessions and scheduled runs that started before it was applied, or just after, aren't stopped. They can also keep their earlier network access. This holds even though applying the configuration turns network egress off unless an Owner's acceptance of its terms is on record, so administrators of Claude Code should account for those sessions and runs.